A forgotten method in a Zoom Windows Meeting SDK listener class can be identified from the build output alone. The compiler's notes name the unimplemented member, list its parameter types and point to the header line that declares it, for instance:

```
'void IAuthServiceEvent::onNotificationServiceStatus(SDKNotificationServiceStatus,SDKNotificationServiceError)': 
  is abstract at auth_service_interface.h(256)
```

Such notes accompany error C2259, "cannot instantiate abstract class", as the partner-built Zoom plugin's implementation guide shows for a class called `AuthServiceEventListener`.